**Design note: what limits `web_search` and `web_fetch` in Claude Managed Agents**

In Managed Agents (beta), the reach of the `web_search` and `web_fetch` tools can be narrowed in two places: the environment in which a session runs, and the toolset defined on the agent. The two controls do not cover the same cases.

*The environment control.* When an environment uses `limited` networking, its `allowed_hosts` list also applies to `web_search` and `web_fetch`. That is the only environment setup that constrains these tools. `unrestricted` networking places no limit on them, and neither does a self-hosted environment.

*Why a self-hosted environment has no such list.* An environment with `type: "self_hosted"` takes a bare configuration:

```json
{"type": "self_hosted"}
```

That object is the whole `config`. The `networking` and `packages` settings do not apply to this type, which leaves no `allowed_hosts` to set.

*The agent control.* The agent toolset works in both environment types, self-hosted included. Either web tool can be switched off with `enabled: false`. Either can also be restricted individually with `allowed_domains` or `blocked_domains`.

| Setup | Does the environment limit the web tools? | Are toolset controls available? |
| --- | --- | --- |
| `limited` networking | Yes, through `allowed_hosts` | Yes |
| `unrestricted` networking | No | Yes |
| Self-hosted | No | Yes |

*Consequence for design.* An agent that may run in several kinds of environment, and that should only consult a few documentation sites, is best restricted in its toolset, because that control is available everywhere. Relying on `allowed_hosts` alone holds only for sessions in a `limited` environment.